Show notes for a podcast app are written by Claude into a `save_notes` tool, and the developer has just made the text appear as it is generated instead of in one late burst. While reading request logs, she wonders which URL the data handling terms for that behavior refer to.

The behavior is fine-grained tool streaming on Claude Platform, which sends a tool's input without server-side buffering or JSON validation. It is enabled with `"eager_input_streaming": true` on a user-defined tool in a streaming request. The applicable endpoint for its data handling terms is `/v1/messages`, the Messages API.

Two statuses are attached to the feature at that endpoint. It is eligible for HIPAA readiness. It is also eligible for zero data retention, with restrictions that apply to Covered Models. Because fragments arrive unvalidated, her code should still guard its JSON parse.